The budget forecast for a screenplay feedback service assumes that any reply Claude stops midway is free, so those requests are entered at zero. Scripts are long, which makes the input side of each request large.

The assumption is wrong for the Claude API. A streaming refusal, which happens when a safety classifier stops a response while it streams, bills the input and the output generated so far when it comes partway through the stream. The script that was sent counts, and so does the partial feedback, even though the app discards that text.

The forecast should include these requests. In the Messages API, the `message_delta` event that carries `stop_reason` `"refusal"` also has a usage figure, such as `"usage":{"output_tokens":18}`. A refusal that comes before any output is a separate case, covered under refusals and fallback pricing.